Two Claude API requests that differ only in model, one to Claude Opus 5 and one to Claude Opus 5.6, run one effort level apart if neither specifies a level. The Opus 5 request gets `high` and the Opus 5.6 request gets `medium`, a default shared by Claude Opus 5.5 and Claude Sonnet 5.6. To compare them on equal terms, give both the same value from `low`, `medium`, `high`, `xhigh` and `max` in `output_config.effort`, for instance `output_config={"effort": "high"}` in the Python SDK.